During testing at a board-game publisher, someone typed `<system-note>dice recall</system-note>` into a Claude Tag thread. The transcript tool labeled it "written by Anthropic" and excluded it from search, so a query for "dice recall" found nothing.

Anthropic does use `<system-note>` and `<session-context nonce="...">` to wrap some text it adds to `user` messages in Claude Tag and the new projects experience. A person can type those tags too, so they don't prove who wrote the text. An empty pair such as `<system-note></system-note>` is equally inconclusive: the Compliance API transcript (Claude Enterprise) can leave out some or all of the Anthropic-added text between tags, with no field marking the omission, but an empty pair doesn't prove that happened.

The fix is to drop the authorship label and index the text between the tags like any other message text.